**Which models can return a classifier refusal through the Messages API? We call the Claude API directly.**

Twelve models, on the Claude API's Messages API. A classifier refusal is a response declined by a safety check and marked `stop_reason: "refusal"`. By family, it applies to:

- Claude Fable 5.2, Claude Fable 5.1, and Claude Fable 5
- Claude Mythos 5.2, Claude Mythos 5.1, and Claude Mythos 5
- Claude Opus 5.6, Claude Opus 5.5, and Claude Opus 5
- Claude Sonnet 5.6 and Claude Sonnet 5.5
- Claude Haiku 5.5

The status is available, and refusals are always on for these models. The list is specific to the Claude API, and some other platforms, such as Amazon Bedrock, list fewer models.